`prefix_diff.py` attribution lines cover edits in `system`, `tools` and `messages` alike. The Python script compares consecutive captured Claude API requests for changes that invalidate replayed thinking on preserved-thinking models such as Claude Sonnet 5.5. The four lines below show, in order, a timestamp appended to the system prompt, a date rendered into a tool description, a reminder text block removed from an earlier user message, and two earlier messages dropped.

```text
system[0] changed at char 53: "... Be concise." -> "... Be concise. Current time: 2026-09-02T15:04:05Z."
tools: lookup_order description changed at char 23: "...order by id." -> "...order by id. Today is 2026-09-02."
messages[2] (user) content[1] (text) removed: {"text":"<reminder>Answer in one sentenc...
messages[1..2] removed (assistant, user)
```